**Browsing our new Claude storage bucket in S3, I see a pile of folders. Which one holds what?**

With Enterprise Frontier Safeguards (EFS), a single customer-held Amazon S3 bucket stores three kinds of content side by side: retained data, transcripts and review files. Transcripts land under `transcripts/`. Review files are split across four folders: `review-cases/`, `review-responses/`, `review-summaries/` and `review-notices/`. Retained data sits in folders at the top of the bucket, among them `slab/`, `media/` and `slab-manifest/`. Each grant and rule that the EFS Terraform setup defines for retained data holds under `safeguards-data/` as well as at the top level.